**Who does what with the SDK browser toolset?**

*A colleague said the Anthropic SDK "does browser use for you." Does that mean I provide nothing?*

You still provide a driver, the piece that operates the browser. With the SDK toolsets for browser and computer use, you can start from a partner's driver or write your own in Python or TypeScript. The SDK then runs the loop and applies the checks you configure. The browser toolset class in the Python and TypeScript SDKs is in beta. Nothing moves to Anthropic's side: Claude's browser use tool is a client toolset, and its calls run against your own browser automation.